After a team reshuffle, engineering manager Kwame keeps a spreadsheet of who is responsible for each Claude Security scan project. It goes stale whenever a project changes hands without anyone telling him.

He can build the list from the Claude Compliance API instead. Each time ownership of a scan project is transferred to a member of the organization, the activity feed records `claude_security_scan_project_ownership_transferred`, delivered as a `ClaudeSecurityScanProjectOwnershipTransferred` object.

```
GET /v1/compliance/activities?activity_types[]=claude_security_scan_project_ownership_transferred
```

Its required fields supply what the spreadsheet needs. `scan_project_id` identifies the project that was handed over (for example "spj_..."), `new_owner_id` identifies the person who became its owner (for example "user_..."), `workspace_id` gives the workspace, and `actor` shows who made the change. A page of results can hold fewer than `limit` activities while `has_more` is `true`, so Kwame's script continues until `has_more` is `false`.